**Cached values that choose a credential source or config directory in Claude Code**

Some environment variables decide where credentials come from or which directory holds configuration. From v2.1.223 onward, Claude Code keeps these inactive in the cached copy of server-managed settings, the organization policy fetched from Anthropic's servers on Teams and Enterprise plans, until the session's fetch confirms the payload. On the operating-system side this covers `HOME`, `XDG_CONFIG_HOME`, `APPDATA` and `USERPROFILE`. It also covers `ANTHROPIC_PROFILE`, `ANTHROPIC_CONFIG_DIR`, and Workload Identity Federation variables, for example `ANTHROPIC_IDENTITY_TOKEN` and `ANTHROPIC_FEDERATION_RULE_ID`.